**Pinning a federation rule to your tenant**

A Claude API federation rule, which binds an external OIDC identity to Anthropic, sometimes has to restrict which tenant it accepts. Three techniques satisfy this: referencing an identity claim like `claims.repository_owner` in a CEL condition, using a subject prefix that pins the tenant like `repo:YOUR_ORG/...`, or matching directly on an identity-bearing claim. The obligation to constrain tenant identity applies to rules on the well-known shared issuers: GitHub Actions, GitLab, Buildkite, Terraform Cloud and Google.